While recording a setup video for clients of her photo-caption tool, a consultant notices something odd: a client deploying Claude on Azure hit a screen asking for a line of business, and that screen isn't in her recording.

The screen belongs to the first Claude deployment in Microsoft Foundry, and she had passed that point long ago. In the new Foundry portal, after selecting **Deploy** on the model card, a first-time deployer does three extra things:

1. Reviews the Azure Marketplace terms.
2. Selects an industry.
3. Selects **Agree and Proceed**.

That last click accepts the terms and subscribes to the Azure Marketplace offer, which matters because Claude usage in Foundry is paid for through the Azure Marketplace. Afterward, the client continues with the deployment name, model version, and region scope, then selects **Deploy**.